**After two pauses in a web research task, I need to ask Claude a follow-up. Which responses belong in the history?**

All of them. When a server-tool loop hits its iteration limit, the Claude Messages API can return `pause_turn`, and you continue the turn with another request. The response that finally ends the turn holds only the final part of it, so the earlier parts exist only in the paused responses.

Keep each `pause_turn` response along with the last one whenever you want to carry the conversation forward or display the whole turn. In Python, a list is enough:

```python
turn_parts = []
# after every client.messages.create call in the loop:
turn_parts.append(response)
```

A helper that returns only its last response drops the rest unless you store them.